**Q: I deployed a Claude model in Microsoft Foundry and named the deployment "finance-team-opus" to fit our naming scheme. That's fine for the Office add-ins, right?**

No, a custom name like that does not meet the requirement. For the Foundry direct connection path, where Claude's Office add-in calls your Microsoft Foundry resource directly, deployment names must use the default model IDs. A deployment of that kind is named after the model itself, for example:

```
claude-opus-4-8
```

The Foundry resource needs at least one Claude model deployed under such a name before Claude for M365 can use this path. The naming rule holds for both credential options on Foundry direct, keyless sign-in with Microsoft Entra ID tokens and the resource API key.